**Q: After someone deleted a project in the new projects experience, a leftover session shows no project ID. Bug in the Claude Compliance API?**

That's expected. In the remote session list (`GET /v1/compliance/apps/sessions/remote`, Claude Enterprise organizations only), `claude_project_id` can be `null` for two reasons: the session isn't in a project, or it remains after its project in the new projects experience was deleted. A `null` alone doesn't show that the session never belonged to a project.

When the field has a value, it starts with `claude_proj_` for a claude.ai project or `chan_` in the new projects experience. Read it from the list endpoint, because the transcript response for a session always reports `claude_project_id` as `null`.